**Q: What action sits behind the Test setup button, and what else goes with it? We don't use `AnthropicFullAccess`, and we're connecting a bucket for Enterprise Frontier Safeguards on Claude Platform on AWS.**

**Test setup** needs `ActivateAccountExternalStorage`. It is one of six storage-related `aws-external-anthropic` actions that your own policy must allow on `Resource: "*"` for Enterprise Frontier Safeguards (beta):

| Task | Action |
| --- | --- |
| Connect a storage destination | `RegisterAccountExternalStorage` |
| Run **Test setup** | `ActivateAccountExternalStorage` |
| View one destination | `GetAccountExternalStorage` |
| List your destinations | `ListAccountExternalStorages` |
| Change a destination's display name | `UpdateAccountExternalStorage` |
| Delete a destination, leaving the S3 bucket | `DeregisterAccountExternalStorage` |

Full setup requires further organization, workspace, key, and STS actions beyond these six.